Utility features are the part of the Model Context Protocol (MCP) data layer that supports additional capabilities beyond discovery, server features and client features. Two examples are notifications, which deliver real-time updates, and progress tracking, which serves long-running operations. The data layer is the JSON-RPC 2.0 based exchange protocol that MCP clients and servers use.